**I'm only changing one status code on an endpoint, a single-line edit. The Postman plugin's api-engineer is meant for bigger work than that, isn't it?**

No, a one-line edit still falls within its scope. In the Postman plugin for Claude, `api-engineer` is meant for adding or changing the behavior of an HTTP API that your service exposes, "however small the code edit." Status codes are named explicitly among the examples, alongside an endpoint, its request or response shape, auth, and limits. The condition for using it is whether the behavior of the exposed API changes, and swapping a status code does change it, regardless of how few lines you touch.